`notifications/events/list_changed` is the one message that the Model Context Protocol (MCP) Events extension adds outside an `events/*` request. SEP-3415 (created 2026-10-05, for protocol revision `2026-07-28` and later) delivers it only to a client that opted in on a `subscriptions/listen` stream. The notification signals that event types or their descriptors changed. When either the client or the server lacks Events support, the other side leaves its core protocol behavior as it is.